# `toolTimeoutSec` in Claude Desktop `managedMcpServers` entries

`toolTimeoutSec` sets how many seconds Claude waits for one tool call to a particular MCP server. Claude Desktop v4.29.0 (2026-10-27) added it to local and remote entries of the managed configuration key `managedMcpServers`. The value runs from 5 to 3,600, and for that server it takes the place of `mcpToolTimeoutSec`. This line in an entry allows ten minutes per call:

```json
"toolTimeoutSec": 600
```